The `content_block_stop` event tells a streaming client whether a tool call from Claude Opus 5.6 is usable. A call that lacks this event is unfinished, so it must not be run or sent back to the API, and its stream can end with an `error` event. Streaming with structured outputs or strict tool use on Claude Opus 5.6 also delivers output in larger pieces, up to 30 seconds apart, so short idle timeouts should be raised.